# Checklist: Modelling Conventions in the xlsx-author Skill

The `xlsx-author` skill is part of the earnings-reviewer agent plugin in Anthropic's financial-services GitHub repository, and it generates .xlsx workbooks as files. It lays down five conventions for those workbooks, mirroring the `audit-xls` skill. A finished file can be checked against each one.

**1. Does the colouring show what each cell holds?** A hardcoded input, that is, a value typed in directly, is blue. A formula is black. A link to another sheet or another file is green.

**2. Are the calculation cells free of hardcodes?** The skill states the rule this way: "Every calculation cell is a formula; every input lives on an Inputs tab." A typed number inside a calculation cell breaks it.

**3. Do externally cited values have names?** Any value that a deck or memo refers to should be a named range, which is a cell or group of cells given a name.

**4. Is there a Checks tab?** The workbook must include one that ties the model out and shows TRUE or FALSE. The examples the skill gives are that the balance sheet balances and that cash flow ties to cash.

**5. Does the file hold a single model?** The skill's rule is one model per file. Claude is told not to append to an existing workbook unless it is explicitly asked to.

The repository's README adds that its agents draft analyst work product, including models, for review by a qualified professional, and that every output is staged for human sign-off.